The CAIS rules in Anthropic's Claude for Financial Advisors plugin include a fallback for when `render_citation_page`, the tool that returns cited pages as images, does not get a page to the advisor. It covers three cases: the result was cut short, CAIS returned an error, or Claude has no way to show the page or save it from the result itself. Claude says which happened in one sentence, then gives the citation as the document carries it and the session link, where CAIS shows the thread with its citations. It leaves no file beside the document that it could not open as the page.